Suppose a Roth conversion analysis was mentioned in a client meeting and is also tracked as a CRM task. The meeting-intelligence tool, such as Zocks, may show it as unresolved while the CRM shows it as resolved. In the advisor's prep document it should appear once, on a merged line that takes its status from the CRM. The `/pre-meeting` skill in Anthropic's Claude for Financial Advisors plugin gives Claude this instruction under the name "one item, one row."